`configs` on a Claude Managed Agents `mcp_toolset` holds per-tool settings for an MCP (Model Context Protocol) server's tools. An entry accepts exactly three fields: `name`, `enabled` and `permission_policy`. The `name` is the bare tool name as the server reports it. No `type` field exists here, and the web settings that `web_search` and `web_fetch` take in the agent toolset are not accepted. With `TOOL_NAME` as a placeholder, an entry looks like this:

```json
{ "name": "TOOL_NAME", "enabled": true, "permission_policy": { "type": "auto" } }
```